**The stored customer issuer list as a gate on key downloads**

Stored customer issuers are the Anthropic URLs that an authorization server has saved, one for each organization it trusts to run agents. In Claude Managed Agents, workload authorization grants (beta, available by request) are short-lived JWTs that Anthropic sends to the server's token endpoint, and the stored list decides whether key retrieval may begin. The server compares the grant's `iss` claim with the list. Only an exact match allows it to fetch signing keys. An `iss` with no stored counterpart fails the issuer check, and no keys are downloaded for it.